Mr. Delgado has a long classroom and a student who sits in the last row. He wants questions on the screen that everyone can read, and he does not want an answer showing up in front of the class before students have responded.

Anthropic's k12-check-for-understanding skill, which builds short formative math checks in Claude for Teachers, addresses both concerns when it makes the check as a slide deck. It tells Claude to give each item its own slide holding the prompt, any figure, and the choices, "large enough to read from the back of the room." It also limits the deck to that content: "Nothing else goes on the deck — no answers, no notes for the teacher." The answers and their interpretation belong in the separate teacher guide, so Mr. Delgado looks for them there and projects only the items.